**Q: Is there a sample Dockerfile for running the self-hosted Agent Proxy in a pod?**

Yes. The example image for Claude Code's self-hosted Agent Proxy (public beta) starts from `debian:bookworm-slim`, installs `ca-certificates` and `curl`, and downloads Claude Code to `/usr/local/bin/claude`. It creates the user `agent-proxy` with UID 10001, its own group, and the home folder `/var/lib/agent-proxy`. Save it in an empty folder on a Linux or macOS machine with Docker:

```dockerfile
FROM debian:bookworm-slim
ARG CLAUDE_CODE_VERSION
RUN apt-get update && apt-get install -y --no-install-recommends ca-certificates curl \
 && rm -rf /var/lib/apt/lists/*
RUN curl -fsSL "https://downloads.claude.ai/claude-code-releases/${CLAUDE_CODE_VERSION:?set with --build-arg CLAUDE_CODE_VERSION}/linux-x64/claude" \
      -o /usr/local/bin/claude && chmod 755 /usr/local/bin/claude
RUN useradd --uid 10001 --user-group --create-home --home-dir /var/lib/agent-proxy agent-proxy
ENV DISABLE_AUTOUPDATER=1
USER 10001:10001
ENTRYPOINT ["/usr/local/bin/claude", "self-hosted-agent-proxy", "run"]
```

The Claude Code version must be v2.1.352 or later. For Arm nodes, use `linux-arm64` in the download URL and `linux/arm64` in the build command.